**Worried about data loss. When Claude Opus 4.1 throws away old thinking, should I resend tool output so it still knows what the tool returned?**

There's no need to. On platforms that still serve it, Claude Opus 4.1 keeps only the current turn's thinking by default, and a user message that isn't a tool result makes it strip the earlier thinking blocks. Those blocks are the only thing removed.

Everything else survives in the request that the Claude API processes: the user messages, the assistant's `tool_use` call, your `tool_result`, the assistant's text replies and your cache breakpoints. What you do lose is cache hits, since the prompt cache misses from the first stripped block. Claude Haiku 4.5 strips the same way, as do Claude Sonnet 4.5, Claude Opus 4 and Claude Sonnet 4 where they're still served.